Marco, a front-end developer, tagged `@Claude` in his team's Slack channel to fix a broken date picker. Claude reported that it had opened a pull request, but when Marco searched GitHub for pull requests under his own name, the fix wasn't there.

He was filtering by the wrong author. Claude Tag, Anthropic's hosted Slack app, acts in a channel with credentials of its own, which an admin provisions, rather than with the credentials of whoever tagged it. A pull request opened from a channel comes from the Claude GitHub App, not from the person who made the request. Marco should look for the pull request from the Claude GitHub App. His habit came from Claude Code, which acts with the user's own credentials. That rule doesn't carry over to a Claude Tag session in a Slack channel.